Halfway through writing an automation that sorts grant emails, a nonprofit's volunteer programmer keeps moving the unfinished file out of the project folder so that it won't run, then moving it back to edit it.

Renaming is enough. In the email-agent demo from Anthropic's claude-agent-sdk-demos repository, listeners are TypeScript scripts that react to email events, and `ListenersManager.loadAllListeners()` loads them from `agent/custom_scripts/listeners`. The method clears the current listeners, reads the directory, and loads only the files that pass this test:

```typescript
if (file.endsWith(".ts") && !file.startsWith("_")) {
  await this.loadListener(file);
}
```

A draft named `_grant-sorter.ts` can therefore stay in the folder without being loaded. When it is ready, she renames it `grant-sorter.ts` and loads again. `loadAllListeners()` returns the array of loaded `ListenerConfig` objects, so she can check that the draft is absent before the rename and present after it.